At a final study visit, a participant still has a rash that started weeks earlier. The clinical research associate monitoring the site asks how long staff must keep checking on it, and how such problems should have been picked up along the way.

The clinical-trial-protocol skill in Anthropic's healthcare plugin (anthropics/healthcare) has adverse events (AEs) assessed at each visit per the Schedule of Activities. The investigator elicits them by asking "Have you had any health problems since your last visit?", participants may volunteer them, and participants are instructed to report new symptoms immediately between visits.

AEs are followed until resolution, stabilization or a determination that the event is unlikely to resolve. One still ongoing at study completion, like this rash, is followed until resolution or for at least 30 days after the last dose. Serious adverse events are followed until resolution or stabilization.